Access Transparency, for an organization enrolled in it, is only partly affected by turning off Anthropic's Compliance API. Recording of Access Transparency events continues the whole time. What stops is reading: the organization can't view those events while the API is off. Once the Compliance API is enabled again, the Activity Feed returns them, including the ones recorded in the interval.